The shortest term for prioritized Claude API capacity is a single month and the longest is a full 12 months, with 3-month and 6-month terms in between. This length of time is the commitment duration of a Priority Tier commitment, the agreement that gives an organization access to the tier served ahead of all other requests. None of these terms can be bought today: service tiers are legacy, Anthropic no longer sells the commitments, and the durations matter only to organizations whose contracts have not yet reached their end date.